`web_search` and `web_fetch` run on Anthropic's servers, yet in a Claude Managed Agents (beta) cloud environment with `limited` networking they are bound by `allowed_hosts`. Fetching a URL on an unmatched host gives the agent an error result, while searching leaves out results from unmatched hosts. An empty host list means neither tool returns a page or a search result. `allow_package_managers` and `allow_mcp_servers` add no hosts for either tool. Note that a host listed for the tools' benefit becomes reachable from the sandbox too.